**Interactive connectors in Claude**

Interactive connectors display live, interactive apps directly in a Claude conversation instead of only returning text. Examples include dashboards, task boards and design tools. Users can work in them without leaving the chat, for instance by filtering data, checking off tasks or adjusting settings. Any action taken in the interface uses the same permissions that the user granted when connecting the tool. Only some connectors have this ability.